Seven programming languages are covered for developers who want OpenTelemetry spans (the records inside a trace) emitted from an SDK: Python, TypeScript, C#, Go, Java, PHP, and Ruby. A Go service and a Ruby application, for example, are both on the list. The component that emits these spans is the Claude SDK, as part of Anthropic's OpenTelemetry export beta.